When the AWS credentials you want Claude Code to use for Amazon Bedrock come from a script instead of your `.aws` directory, have the script print them as JSON and give Claude Code its command line. Without that configuration, which is the default state, Claude Code uses the ambient AWS credential chain. The string key that holds the command is `awsCredentialExport`. It can go in `~/.claude/settings.json`, `.claude/settings.json`, `.claude/settings.local.json`, or the managed settings your organization deploys:

```json
{
  "awsCredentialExport": "/bin/generate_aws_grant.sh"
}
```